Immediate, same-day and this week are the three response times attached to escalated support issues. Immediate attention goes to Critical cases: production down, data at risk, a security breach or multiple high-value customers affected. Same-day attention goes to High cases, where major functionality is broken, a key customer is blocked or a service level agreement (SLA) is at risk. Attention within the week suffices for Medium cases, which are significant but have a workaround and carry important, non-urgent business impact. This scale belongs to the customer-escalation skill in Anthropic's customer-support plugin (anthropics/knowledge-work-plugins repository).